**Q: Is it true that Anthropic's own sales leader Travis Bryant tried Claude Code before settling on Claude Cowork?**

Yes. Travis Bryant, Head of US Mid-Market GTM (go-to-market) at Anthropic, says he tried Claude Code but never got comfortable working with the terminal. In his words, "Claude Cowork wraps the same engine in an interface I can work in." He describes that as the moment it clicked: he finally had a way to hand off work and trust that it would get done. He now uses Claude Cowork for customer briefs, weekly forecasts and scoring his 4,000 accounts.